# Worked Example: An App Tool in a CDN-Loaded MCP App View

A developer has a shopping list MCP App that renders in Claude, and its view (one rendered instance of the UI) loads the MCP Apps SDK from a CDN. The goal is that a user can say "add milk" and see milk appear in the open list. That calls for an app tool, a tool registered in the app that lets Claude change what is on screen. App tools aren't available in every organization or conversation.

Because of the CDN setup, the developer uses the handlers. The existing CDN import of `App` stays, and the line `import { App } from "@modelcontextprotocol/ext-apps"` is not used. The HTML gains `<ul id="items"></ul>`.

```js
// Keep the view's existing CDN import of App here.

const app = new App(
  { name: "Shopping list", version: "1.0.0" },
  { tools: { listChanged: true } }
);

app.onlisttools = async () => ({
  tools: [{
    name: "add_item",
    title: "Add item",
    description: "Add an item to the shopping list that is open in this view.",
    inputSchema: {
      type: "object",
      properties: { name: { type: "string", description: "The item to add" } },
      required: ["name"]
    }
  }]
});

app.oncalltool = async ({ name, arguments: args }) => {
  if (name !== "add_item" || typeof args?.name !== "string") {
    return { content: [{ type: "text", text: "Nothing was added. Call add_item with the item's name as a string." }] };
  }
  const item = document.createElement("li");
  item.textContent = args.name;
  document.querySelector("#items")?.append(item);
  return { content: [{ type: "text", text: "Added " + args.name + "." }] };
};

await app.connect();
```

`onlisttools` resolves to an object with a `tools` array, each entry carrying a name, title, description and JSON Schema. `oncalltool` receives the tool name and arguments. A wrong name or a non-string item gets a text reply describing the proper call; a valid call with `milk` appends the entry and returns "Added milk."